**Q: Our team is a mix of engineers and people who don't write code at all. I assumed each person would have to configure their own environment in Niteshift, and that it's only useful to developers anyway. True?**

Niteshift says otherwise on both points. According to the company, a team sets up Niteshift once, and the dev environment is then standardized for that team. It also says that any changes or optimizations immediately benefit every team member, "technical or not," which covers the people on your team who don't write code. Niteshift, a cloud agent platform powered by Claude and listed in the Claude Marketplace, presents this capability under the name "Development for All."